Olu keeps his support agent's allowed skills short, but once a week he wants to run a security review himself. He has been editing the allowlist each time and reverting it afterwards.

That edit is unnecessary in the Claude Agent SDK. Starting the prompt string with `/<name>` runs a command, and this dispatch is independent of the `skills` option, the list of skills Claude may invoke. A user-invocable skill runs by name even when the list omits it:

```typescript
for await (const message of query({
  prompt: "/security-check",
  options: { skills: ["pdf", "docx"] }
})) {
  console.log(message);
}
```

One class of commands needs preparation. Those that act on conversation history, such as `/compact`, require prior messages to work with.